**All I saved was the Slack channel's `slch_` ID. Can I detach a Bundle with that?**

The channel ID isn't what the detach request uses. In the Claude Tag API, which is in beta for Claude Enterprise organizations only, a detach identifies the attachment itself. That takes a pair of IDs: the Bundle target's ID, which begins with `btgt_` and names one attachment, and the ID of the Bundle (the named set of access), which begins with `capp_`.

To recover the `btgt_` value, look up where the Bundle is attached. The same lookup shows you the Bundle's other attachments. That matters because Claude keeps the access through any attachment that remains, such as one on the workspace that contains your channel.